**Delivering prompt text literally (TypeScript Agent SDK)**

A prompt that starts with `/` or contains an `@path` mention may be meant as plain text, not as a command or a mention to expand. To have Claude Code pass such text through unchanged, mark the `SDKUserMessage` with `client_composed: true`. For the same treatment on all messages, turn on the `verbatimPrompts` option, and the SDK sets the flag on each one for you. The minimum versions are Claude Code v2.1.248 and TypeScript Agent SDK v0.3.280.

```typescript
const message: SDKUserMessage = {
  type: "user",
  message: { role: "user", content: "Explain what typing @src/index.ts means" },
  parent_tool_use_id: null,
  client_composed: true,
};
```